More capacity for reading, evaluating and judging information is what one investment firm wants its analysts and portfolio managers to gain from Claude. Those professionals work through large volumes of material and form a view by applying their own judgment. The work matters because the firm manages actively and bases its investment decisions on in-house fundamental research. The firm is T. Rowe Price, which announced its expanded use of Claude with Anthropic on September 10, 2026.